**Troubleshooting: a Managed Agents dream ended with `status` set to `failed`**

This entry applies to dreams in Claude Managed Agents (research preview, Claude API, beta header `dreaming-2026-04-21`). A dream is an asynchronous job that reads an input memory store and past sessions and produces a separate output memory store.

**Start with `error.type`.** Three known values point at the inputs:

| `error.type` | Cause |
| --- | --- |
| `input_memory_store_too_large` | The input store is bigger than the pipeline's size limit. |
| `input_memory_store_unavailable` | The input store was archived or deleted after the dream's creation. |
| `input_session_unavailable` | One of the input sessions was deleted after the dream's creation. |

Three others concern the pipeline:

| `error.type` | Cause |
| --- | --- |
| `timeout` | The run went past its runtime budget. |
| `memory_store_org_limit_exceeded` | The organization reached its cap on memory stores while the pipeline was provisioning working storage. |
| `internal_error` | The pipeline failed for an unclassified reason. |

These six values are not a complete list, so error handling needs a branch for types it does not recognize.

**Did the failure damage my memory?** The dream itself never changes or removes its inputs. If the input store is gone or archived, something other than the dream did that.

**Is any of the work recoverable?** The output store is left as it was at the moment of failure, with partial contents that you can inspect. Clean it up with the Memory Stores API when you have no use for it.

**How can I see what the pipeline was doing?** From the time a dream is `running`, `session_id` names the session that carries out the pipeline. That session is archived, not deleted, when the dream ends, so its transcript survives the failure. On a later run, you can stream the same kind of session's events to watch reads and writes live.